While reviewing a pull request to the anthropic-sdk-csharp repository, Anthropic's official C# SDK, a reviewer notices that some generated service tests carry a test attribute, some have none, and some are marked as skipped. She wants to know whether the inconsistency is a mistake.

The repository's CLAUDE.md guide describes three cases for generated `*ServiceTest` methods:

- A method with a `[Theory] + [AnthropicTestClients]` wrapper in a `*MultiClientTest` class runs against every client flavour through that wrapper, and its own `[Fact]` is removed.
- A method without such a wrapper keeps `[Fact]` and runs once, against the default client.
- A method marked `[Fact(Skip = …)]` stays as it is, because the mock can't serve that endpoint.

The reviewer can therefore check each unattributed method for a matching wrapper, and leave the skipped ones untouched.